A journalist covering digital currencies spends each morning opening separate tabs: one for news, one for governance documents, one for market numbers, one for the tokens she tracks. She wants to ask for all of it in one conversation with Claude.

The Blockworks plugin, listed in the Claude plugin marketplace, covers that range. It supplies crypto research and market data from Blockworks and lets a user do four things: search research, news and governance documents; query datasets on assets, protocols and markets; read Blockworks' monitoring coverage of industry developments; and read the user's own watchlists. Her news and governance tabs correspond to the document search, her market numbers to the datasets, and her tracked tokens to the watchlists. She gets the plugin through the "Add to Claude" link on its marketplace listing.